# Failures you prevent and failures you recover from

An application on Claude Models on Google Cloud (Anthropic managed) meets two kinds of platform-specific failure, and each kind is handled at a different time.

The first kind is knowable before any traffic flows. User profiles show this well. The platform supports creating, retrieving, listing and updating them, on the condition that the code uses the latest SDK client or calls the organization-level base URL. Old clients misbehave in predictable ways: outdated Python, TypeScript, Java, C# and PHP clients address the workspace URL, Go before 2.3.0 exposes nothing but `client.Beta.UserProfiles`, and Ruby before 2.3.0 raises `NotImplementedError`. These are version problems, so they are solved in the dependency file. Deletion is another design-time matter. The docs don't list delete for user profiles on this platform, so a feature plan shouldn't presume it works.

The second kind shows up only in the API's response, and the code needs a path prepared for it. Two optional request fields fall here.

Fine-grained tool streaming is generally available on the platform, yet `eager_input_streaming` may draw a 400. The recovery is to resend the request with that field absent.

Server-side `fallbacks` is a beta feature here, with the `"default"` form included on Claude Sonnet 5.5. When the API rejects the field, recovery has two steps: remove `fallbacks` from the request, then use the SDK's `BetaRefusalFallbackMiddleware`.

The two recoveries differ in what they leave behind. After `eager_input_streaming` is dropped, nothing replaces it. After `fallbacks` is dropped, the middleware takes over its job from the SDK side.